To guess how much Claude reasoned before answering, the developer of a chemistry tutoring bot has been estimating the size of the visible reply and subtracting it from the token total. The estimate is rough, and it is unnecessary.

The Claude Messages API reports the thinking count directly, at `response.usage.output_tokens_details.thinking_tokens`. Output tokens are at `response.usage.output_tokens`. Anthropic's Python example for comparing effort levels (effort being the setting for how many tokens Claude spends on a response) reads both:

```python
client = anthropic.Anthropic()

response = client.messages.create(
    model="claude-opus-5-6",
    max_tokens=16000,
    output_config={"effort": "high"},
    messages=[{"role": "user", "content": "Why is water a polar molecule?"}],
)

details = response.usage.output_tokens_details
thinking = details.thinking_tokens if details else 0
output = response.usage.output_tokens
```

The `if details else 0` guard checks `output_tokens_details` first and counts thinking as 0 when it is empty, so the code never reads `thinking_tokens` from an empty value.